Of the Cargo features offered by the `anthropic` crate, `admin` is the one that adds the Admin API. A Cargo feature is an optional part of a Rust crate, turned on by name, and the `anthropic` crate is the Anthropic Rust SDK, an async and typed client for the Claude API that is in beta. This command turns `admin` on:

```bash
cargo add anthropic --features admin
```